`kubectl -n cma delete sandboxclaims --all` is part of clearing old sandboxes, which can't start their workers once self-hosted Claude Managed Agents on Kubernetes uses the egress gateway (`cma-egress`). Skip this if no sessions have run. Otherwise copy needed files first: every session's `/workspace` files are permanently deleted, finished sessions included.

```bash
kubectl -n cma scale deployment cma-dispatcher --replicas=0
kubectl -n cma delete sandboxwarmpools --all
kubectl -n cma delete sandboxclaims --all
kubectl -n cma delete sandboxes --all   # also run on GKE
```

Rerun `kubectl -n cma get sandboxes,pods,pvc` until nothing appears. The sandbox-side `helm upgrade` restarts the dispatcher.